**C# LSP (csharp-lsp)**

C# LSP is a plugin for Claude Code, listed in the Claude plugin marketplace on claude.com under the identifier `csharp-lsp`. Its listing summarizes it as a "C# language server for code intelligence." The plugin integrates a C# language server, the program that analyzes the code and supplies features such as completion and diagnostics, into Claude Code, and the result is code intelligence for C# projects.